Three hundred claude.ai projects sit in a shipping broker's organization, and the engineer building its cost allocation tool needs their identifiers in bulk, including those of the older classic projects.

Claude Platform's project tag endpoints (beta, header `ce-project-tags-2026-10-09`) take claude.ai project IDs. For a classic project's ID, or for many IDs at once, three sources exist:

- **Export CSV** on the spend by project or tag page under **Organization settings** in claude.ai lists projects with spend, covering up to the last 30 days.
- The Claude Enterprise Analytics API lists projects with activity in the requested period.
- List projects in the Compliance API lists every project.

If she chooses the Compliance API, its `read:compliance_user_data` scope belongs on a separate key from the one that sets tags, since a key with that scope can read every chat, file, and project in the organization.